Viewing someone else's shared screen and sharing your own take separate routes in the Windows Zoom Video SDK. For a remote share, wait for the delegate callback `onUserShareStatusChanged` and call `subscribeWithView(hwnd, aspect)` on the `IZoomVideoSDKShareAction*` it receives. For your own share, call `startShareScreen(monitorId)` and later `stopShare()`. The partner-built Zoom plugin's video-sdk skill, kept in Anthropic's knowledge-work-plugins repository, places those last two methods on the singleton from `sdk->getShareHelper()`, named `IZoomVideoSDKShareHelper`.

```cpp
// Remote share, inside onUserShareStatusChanged
shareAction->subscribeWithView(hwnd, aspect);

// Your own share
sdk->getShareHelper()->startShareScreen(monitorId);
sdk->getShareHelper()->stopShare();
```